**Unsigned requests in Inference hooks**

An unsigned request is one that reaches the AI security server, the organization's HTTPS verdict service, without Anthropic's signature, and the server should reject it. Inference hooks (Claude Enterprise only) cannot be enabled without a signing secret, and setup creates that secret ahead of the first connection test, so the test carries a signature as well. A single exception exists: organizations that turned the feature on before secrets became required keep sending unsigned requests until an administrator generates one. Their servers accept such requests only until the administrator confirms the secret exists.